A ski resort's concierge bot has nothing to do from May to November. The developer would like to park its agent and environment for the summer, then bring them back with the first snow. Archiving sounds like the email feature of the same name, where anything put away can be restored.

Claude Managed Agents treats archiving differently: it cannot be undone for sessions, agents or environments. An archived session, produced by the SDK call `client.beta.sessions.archive(sessionId)`, is read-only and has no unarchive. Archiving an agent or an environment is permanent too, and new sessions can no longer reference it.

For the resort, archiving in May would mean that no December session could use that agent or environment. Anything needed next season should stay unarchived. Last winter's sessions can also stay in place, since they are the debugging record in the Console session viewer.